A curriculum coordinator notices that her staff often request lessons in shorthand: a standards code, a program name or a framework, with no subject stated. She wants to know which shorthand Claude can use to place a request.

The `k12-lesson-plan-creation` skill, from the anthropics/k12-teacher-skills repository, lists routing cues for each of its four subjects. CCSS-M codes and IM (Illustrative Mathematics) point to math. CCSS-ELA codes (RL/RI/RF/W/L) point to ELA. Phenomena, NGSS Performance Expectations and OpenSciEd signal science. The C3 inquiry arc and state social-studies standards signal social studies. Ordinary topics count too: fractions for math, phonics for ELA, chemistry for science, civics for social studies. The cue matters because the subject decides which reference file Claude reads, so a request that mentions OpenSciEd leads to `references/science.md`.